**Q: Can an ordinary morning report run overwrite my saved floor layout?**

It cannot. Under the floor layout contract in Anthropic's claude-for-manufacturing plugin, the only writer is the setup turn of the `daily-production-report` skill, an attended turn. Even that turn writes only after two things have happened: the person has confirmed the matches between shapes on the drawing and machines in the data, and the person has typed a name or role. Every other run only reads the layout, using it to draw the floor view with each machine's figures in place.